Fourteen meetings next week, fourteen separate prep files, and every one looked equally important. Lucia, a marketing lead, spent Sunday evening clicking through a folder and still didn't know which calls deserved her attention.

Two phrases in her Claude Cowork week-ahead prompt change that. Adding "flag the three I most need to prep for" makes Claude commit to a priority call instead of treating every meeting as equal weight. Adding "Write it all to a single week-ahead doc" asks for one combined output, which she can read top to bottom on Sunday instead of opening a folder of files. Together they look like this:

```
Draft a one-paragraph agenda for each and flag the three I most need to prep for. Write it all to a single week-ahead doc for Sunday night.
```